Mei runs the front desk of a veterinary practice and wants her Zoom Phone text conversations shown inside the practice's scheduling screen. The developer she hired asks whether showing every receptionist's texts, rather than only Mei's, would call for different API calls.

It would not. The Zoom plugin in Anthropic's `knowledge-work-plugins` repository lists Zoom's classic OAuth scopes, or named app permissions, in `classic-scopes.md`. Two of them fit: `phone_sms:read` views your Zoom Phone SMS information, and `phone_sms:read:admin` views all users' SMS information. Both are associated with the same six APIs: Get SMS by message ID, Get user's SMS sessions, Get account's SMS sessions, Get SMS session details, List user's SMS sessions in descending order, and Sync SMS by session ID.

The developer chooses by reach: `phone_sms:read` for Mei's own texts, or `phone_sms:read:admin` for everyone's.